**`evaluate_end_to_end` in the Claude Cookbook RAG guide**

`evaluate_end_to_end(answer_query_function, db, eval_data)` is the Python function in the Claude Cookbook guide "Retrieval augmented generation" that tests final answers. For each item it generates an answer with `answer_query_function(query, db)`, then asks Claude Sonnet 5.5, acting as an LLM judge (a model that grades another output), to compare that answer with `item["correct_answer"]`. It returns accuracy, defined as correct answers divided by total questions, along with a list of true/false results per question.

```python
generated_answer = answer_query_function(query, db)
...
accuracy = correct_answers / total_questions
return accuracy, results
```